Ines, a university systems administrator, sees a toggle already in the off position and moves on, sure that she has recorded a firm "no". The toggle is **Allow desktop extensions**, shown for Claude Desktop on third-party (3P) in the Enterprise Admin Console and in the in-app configuration window. It controls the key `isDesktopExtensionEnabled`.

Installed desktop extensions (`.mcpb` files) don't load while that key is `false`, which is its default. The switch, however, also looks off when the key is merely unset. The difference matters: in Claude Desktop 20.10192.0 or later, setting the key to `false` keeps the app from starting servers that plugins bundle as `.mcpb` or `.dxt` files, and leaving it unset doesn't. To set the key to `false`, Ines turns the switch on, turns it off again, and saves her changes.